To help merchants of every size get more done in less time, Shopify wanted an assistant that could offer personalized, expert-level commercial guidance through conversation. Anthropic's customer case study on Shopify describes the result: an AI-enabled commerce assistant with advanced reasoning, grounded in Shopify's own knowledge, context and data, and running on Anthropic's Claude hosted on Google Cloud. Shopify calls that assistant Sidekick.